**Refused actions and slower typing on macOS in Claude Code**

Some refused actions and slower typing on macOS are stated effects of newer safety rules that Claude Code adopted in release 2.1.332 for its computer use feature. That release also cut the context computer use occupies before Claude calls on it, and improved setup by letting the Screen Recording permission prompt restart Claude Code and pick the chat back up.